**Q: Our admin controls plugins and hasn't made Commercial Legal available. Am I stuck until I get /review?**

No, the plugin is optional. In Claude Cowork, the Commercial Legal plugin's `/review` skill reviews a vendor agreement, NDA or SaaS subscription against your team's playbook, flags the deviations and drafts the redlines. It saves you from structuring that request yourself. If your admin manages plugins and this one isn't available yet, skip it and write a plain prompt. Ask Claude to review the contract clause by clause against your playbook, mark each clause green, yellow or red, and draft redlines for the yellow and red ones. That prompt works without the plugin.